**I uploaded a new version with an extra skill, but the plugin's `components` still shows the old list. Did the upload get lost?**

Probably not. In the Claude Enterprise Plugins API, six fields of the plugin object describe the *served* version, meaning the one members are given: `display_name`, `description`, `manifest_version`, `content_scan`, `components`, and `reach`. If the plugin is pinned, your upload is held back and those fields keep describing the earlier version. Compare `served_version_id` with `latest_version_id` to confirm.

This design lets a single `GET /v1/organizations/plugins` call show what members are being served, for plugins in the organization's marketplaces and in members' personal marketplaces alike. To inspect the newer upload, list the history with `GET /v1/organizations/plugins/{plugin_id}/versions`.